**Q: Claude Code keeps charting my Prometheus query results automatically. Can I stop that but still ask for charts?**

Yes: turn off **Auto charts** in `/config`, which stops only the automatic ones. The charts come from `cc-plugin-easel`, a built-in mod (a plugin shipped with Claude Code). It gives Claude a tool for drawing charts, and it can chart MCP results automatically when they're in a supported time-series format, such as a Prometheus range query result. To remove the whole feature, disable the mod in `/plugin`.

It's on only in sessions that meet its requirements. These include signing in with a claude.ai subscription, Claude Code v2.1.321 or later (v2.1.326 or later for Team and Enterprise), and macOS or Linux outside WSL.